**Pasted my Claude API key with a typo while setting up self-hosted Claude Managed Agents on Docker Compose. What's the right way to swap it?**

Fix the `ANTHROPIC_API_KEY` value in `.env`, then bring the stack up again from the terminal that you use for `docker compose`. A rejected key appears as a `not_ready` readiness answer with the `upstream` check in the state `failed`. One trap can undo the correction: when your shell also sets `ANTHROPIC_API_KEY`, Compose takes the shell's value and your edit to `.env` has no effect. In that case, clear the variable first:

```bash
unset ANTHROPIC_API_KEY
docker compose up -d
```

The `unset` line is needed only if the shell sets the variable.